Interop.io, Julius AI and Snowflake all carry the Data and analytics tag in Anthropic's "Powered by Claude" directory of businesses that use Claude. Interop.io provides an enterprise integration platform for data flow and interoperability between different applications and systems. Julius AI is an AI Data Analyst that lets anyone analyze data and create visualizations. Snowflake covers the end-to-end data lifecycle, from ingesting and processing data to building and sharing data and AI applications.